Read-only mounting of the `/workspace` volume is one of two routes to a session's files on a self-hosted Claude Managed Agents server. The other route is copying them out of the container or pod while it's running. Both routes share one rule about tooling: pick a tool that doesn't follow symbolic links, with `tar` as an example. Since a pause ends the sandboxes of the agent's sessions, the running container or pod may be gone after one.